**`deniedModels` in Claude Code**

`deniedModels` is a Claude Code setting that blocks specific models. It overrides `availableModels`, the allowlist of models that users may select, so a model that the allowlist permits stays blocked when it is also denied. The key also works when no allowlist exists. Claude Code hides a blocked model from the `/model` picker, rejects any attempt to select it, and makes the picker's Default option skip it. The setting belongs in managed settings, which an organization deploys, and it needs Claude Code v2.1.283 or later.